The only engineer at a two-person startup spends a morning switching between browser tabs. One holds Vercel's documentation, another shows his projects and their deployments, and a third has the logs from a release that went wrong. He wonders whether these jobs can be handled together.

Vercel MCP, the official MCP server from Vercel, is offered in the Claude marketplace as the Vercel connector. According to its marketplace listing, it covers three kinds of work "all in one place." Users can search and navigate documentation, manage projects and deployments, and analyze deployment logs. Those three match his three tabs, so the listing's claim speaks directly to his problem.

He can get the connector from its page in the Claude marketplace by choosing "Add to Claude." Among its listed tools are `search_vercel_documentation`, `list_projects`, `list_deployments` and `get_deployment_events`.